**Q: Why does a Claude Enterprise MCP tunnel have a setup token at all? Isn't the connect token what gets us linked to Anthropic?**

The two tokens do different work. The connect token is for `tunnel-client`, which opens the outbound connections. The setup token is for the `setup` component and concerns certificates.

`setup` creates a server certificate for the proxy (`mcp-proxy`), along with the certificate authority (CA) that signs it. It then uses the setup token to add that CA to the tunnel, which is what lets Anthropic verify the proxy's certificate. Unless you use your own certificates, `setup` relies on the tunnel certificate API, which is in beta.